A contractor joins a team that builds museum audio-guide scripts with agents. He has a company account, the extracted archive for the team's self-hosted Claude Managed Agents server, and the server's address. He was about to ask someone to send him the shared key.

If the administrator has enabled terminal login, he can sign in as himself. From the top directory of the extracted archive he runs:

```bash
./cma-server-admin login https://cma.example.com
```

A browser opens on the identity provider's sign-in page. Afterward, the command writes a profile called `cma-server` for the `ant` CLI. If the team registered a redirect URI other than `http://127.0.0.1/callback`, he adds its `-listen` flag to the command.

One step remains before using `ant`: he sets `ANTHROPIC_BASE_URL` to the same URL, because without it `ant` can send requests to `api.anthropic.com`.